A beat or miss is measured against consensus expectations, so an earnings update names the consensus provider (Bloomberg, FactSet or similar) and dates it "as of" the pre-earnings close, while actual results point to the earnings release or the 10-Q filing. Guidance needs two hyperlinked citations: the call transcript or release for the current outlook, and last quarter's materials for the earlier one. These rules are in best-practices.md, within the earnings-analysis skill of Anthropic's earnings-reviewer plugin in anthropics/financial-services.